An environment in Claude Tag is the sandboxed compute configuration in which a Slack channel's sessions run. Each environment carries its own network access setting. That setting matters because domain entries, which an admin adds to let Claude reach a host without a credential, open hosts one at a time. When a channel's work needs more of the web than a list of individual hosts can reasonably cover, the environment's network access setting is what grants the broader access.